# Troubleshooting: scheduled tasks still run after projects were turned off (Claude Desktop on 3P)

**Symptom.** An administrator of Claude Desktop on 3P set the managed-configuration key `projectsEnabled` or `projectCoordinatorEnabled` to `false`, yet scheduled tasks continue to run, including in projects that had been paused.

**Cause.** This is expected. When `projectsEnabled` is off, a scheduled task in a project carries on even if the project was paused, and a task open in a project also keeps working. What stops, on the user's own computer, is the chat that starts a project's tasks, which takes no messages. When `projectCoordinatorEnabled` is off, people keep their projects and tasks and can read project chats without sending messages there, and **Free up space** deletes a thread's files with the thread. Scheduled tasks, again, keep running, paused project or not.

**Fix.** Turn off the boolean key `scheduledTasksEnabled` ("Allow scheduled tasks", since version 2.110.0):

```json
{
  "scheduledTasksEnabled": false
}
```

Scheduled tasks then stop running, and neither users nor Claude can create new ones.

**Side effects to expect.**

- Sessions start without Claude Code's own scheduling tools, so the `/loop` command is missing.
- Existing scheduled tasks are not deleted. They resume once the key is turned back on.
- While the key is off, those tasks no longer keep their project's chats and tasks from being deleted under a retention period. An organization with a retention period can therefore lose project chats and tasks during the pause, even though the scheduled tasks themselves survive it.